**Design note: keeping Claude Managed Agents definitions in the repository**

*Decision.* Our agents and environments for Claude Managed Agents will live as files under version control, managed with `ant apply`, a command of the `ant` CLI. The command handles agents, environments, and other Managed Agents resources, so a definition such as `./agents/summarizer.md` can be reviewed like any other file.

*Where IDs come from.* Commands that act on a resource need its ID. Once `ant apply` has run, `claude-lock.json` holds the mapping: the entries under `resources` are named for their files, and each has an `id`. Anyone who needs the summarizer's ID looks up `./agents/summarizer.md` there.

*How a session starts.* A session needs an existing agent and an existing environment. The two IDs from the lock file go to `--agent` and `--environment-id`:

```bash
ant beta:sessions create \
  --agent agent_011CYm1BLqPXpQRk5khsSXrs \
  --environment-id env_01595EKxaaTTGwwY3kyXdtbs \
  --title "Summarization task"
```

What comes back includes the session's `id` (prefixed `session_01` in our example runs) and its `status`, for instance `"running"`.

*One-off investigation.* We will not build tooling for occasional questions about these resources. With `ant` installed and authenticated, Claude Code can issue `ant` commands, parse their structured output, and act on the results, and no custom integration code is required. A teammate can simply ask, "List my recent agent sessions and summarize which ones errored."